**First time touching container releases, so bear with me. A change request for our Claude Enterprise MCP tunnel has a field called "release identifier". What am I supposed to put there?**

Put two things: the version and the digests. Each release of the MCP tunnel stack in Claude Enterprise is identified by both, and Anthropic lists them in its "Releases" reference, so take the values from there.

Two network facts go with a release change. During an install or upgrade, Helm, cluster nodes and Docker connect to `us-docker.pkg.dev`, or to your own registry mirror, on TCP 443. Verification happens beforehand with cosign, which needs TCP 443 to `us-docker.pkg.dev` and `tuf-repo-cdn.sigstore.dev`.